Before her team moves its support assistant onto Threads in the Claude Messages API, an engineering manager asks which of their current request options and account settings could be in the way. The list she needs is the type `ThreadUnsupportedFeatureName`. Each of its values names a request field or an organization setting that Threads do not support, and there are six:

- `"cache_control"`
- `"context_management"`
- `"fallbacks"`
- `"hipaa"`
- `"inference_hooks"`
- `"thinking"`

Because the names cover organization settings as well as request fields, she checks both the team's request code and the organization's configuration. These same values are the ones that appear in the optional `unsupported` array of a `"thread_unsupported_request"` error, so her team can match an error entry against the six names.